Tomasz inherited a recipe-scaling service from a colleague who left. One line in it selects the model, `claude-sonnet-5-5`, next to a comment that reads "is this a fixed version or a nickname?" Nobody answered, so the team has been rerunning the same ten recipes every Monday to see whether anything shifted.

Claude Platform has a page devoted to this kind of question: "Model IDs and versioning", at https://platform.claude.com/docs/en/about-claude/models/model-ids-and-versions. It explains how model IDs, aliases and pinned snapshots work, which are the terms Tomasz needs in order to answer that comment.

He should also keep the platform in mind while reading, because the identifier for Claude Sonnet 5.5 is not spelled identically everywhere. The Claude API uses `claude-sonnet-5-5`, Amazon Bedrock uses `anthropic.claude-sonnet-5-5`, and Amazon Bedrock (bedrock-runtime) uses `global.anthropic.claude-sonnet-5-5`.